**What happens when a payment mandate fails validation in the fraud-review cookbook agent?**

*I figured a bad mandate was one more risk signal, weighed with the rest or sent to a human. Right?*

It is stricter than that. The Claude Cookbook fraud-review agent, built on Claude Managed Agents and MongoDB Atlas, treats mandate validation as a hard gate. Its `verify_mandates` tool validates the AP2 Checkout and Payment Mandate JWTs for signature, constraints and double-spend. The system prompt names three failing results: `valid=false`, `constraints_satisfied=false` and `double_spend_detected=true`.

Any one of them is enough. The agent is instructed to call `record_decision` immediately with `decision="reject"` and to skip the remaining steps for that transaction. So the precedent search (`hybrid_search_similar_frauds`) and the ring check (`detect_fraud_ring`) are skipped, and the case is not escalated to a human.